Each time an accounting product's tool accepts a scanned invoice, it books a new ledger entry. The lead developer worries that the same request, sent twice, would book the invoice twice.

Her MCP server receives files as a Claude connector, using the experimental File Uploads and Downloads extension (`io.modelcontextprotocol/files`). An upload takes two calls, and the second one, which carries the `requestState` value that the first returned, runs the tool. If a tool is unsafe to run twice, the server has to handle two cases:

* **A repeat of a second call that succeeded**: respond with error `-32602` without running the tool again.
* **Two copies of a second call sent at once**: run the tool once, and respond to the other copy with `-32602` or `isError: true`.

She tests both cases with curl, starting each from a new first call, and checks that the ledger gains exactly one entry.